A session can report activity while every one of its threads is quiet. In Claude Managed Agents (beta), that is the expected picture during a workflow run, meaning one execution of an agent-written program that coordinates many agents: the status stays `running` for as long as the run is running. The picture changes once some thread needs an answer from your client and no thread has work in progress. At that point the session becomes `idle`, and the stop reason it carries is `requires_action`.